A chart can lose readers when its data elements blend into the background, when meaning depends only on where things sit spatially, or when it stops working once printed in black and white. Sufficient contrast, added labels, and a thought for black-and-white printing address those three problems. All three appear as general accessibility guidance in the data-visualization skill, part of the Data Analyst plugin in Anthropic's knowledge-work-plugins repository.